**I'm about to have Claude restructure a big chunk of my codebase in the desktop app. Can I see what it intends to do first?**

Yes, use the Plan permission mode. In Claude Code Desktop, the Code tab of the Claude desktop app, the permission mode sets how much Claude can do without asking for approval, and you can check it in the row under the prompt box. In Plan, Claude proposes an approach before starting the work, which is useful before a large refactor like yours.

Manual mode answers a different need. There, Claude asks before editing files or running commands, so you approve individual changes. Plan gives you the proposed approach at the outset.